**Acting on the main checkout on purpose**

Sometimes you do want a command to touch the main checkout even though your Claude Code session is isolated in a worktree. Claude's attempt gets refused, because the worktree isolation checks block commands that would run in the main checkout, which their messages call the shared checkout. For a deliberate action of that kind, the way forward is to enter the command by hand in a terminal that isn't part of the session.